To cut repetition in a restaurant-booking assistant, a developer writes one Python helper that builds every reply to the agent's function requests. It puts the request's ID under a single key, both for the host's approval and for the booking result.

The helper needs two keys. In Claude Managed Agents, both replies to a custom tool call point at the same value, the `event.id` of the `agent.custom_tool_use` event, yet they name the field differently. The approval event, `user.tool_confirmation`, uses `tool_use_id`. The output event, `user.custom_tool_result`, uses `custom_tool_use_id`.

```python
confirmation = {
    "type": "user.tool_confirmation",
    "tool_use_id": event.id,
    "result": "allow",
}
result = {
    "type": "user.custom_tool_result",
    "custom_tool_use_id": event.id,
    "content": [{"type": "text", "text": "Table booked for 7pm."}],
}
```

Each is sent with `client.beta.sessions.events.send`. For an approved call, the confirmation goes first and the result follows.